**What the Recipe360 plugin includes**

The Recipe360 plugin in the Claude marketplace lists two items under "What's included." The first, named Recipe360 with a capital R, runs on the user's computer. The second, named recipe360 in lowercase, runs a person's repeatable data workflows through Recipe360. The plugin's listing calls these repeatable data workflows "recipes."